Handing a custom HTTP client to an Anthropic SDK looks different in PHP, Java and Go, although the timing is shared: it happens during client creation. A PHP developer won't find the word "client" in the key, since the form is `requestOptions: ['transporter' => $httpClient]`, where `$httpClient` is the replacement. A Java developer goes through a builder, `ClientOptions.builder().httpClient()`. A Go developer uses an option function, `option.WithHTTPClient()`. Whichever form applies, the custom client is what sends Claude requests once any registered middleware (request interceptors) has run its outbound code.